Developers who rely on preserved thinking sometimes wonder whether slow tools are off limits. They are not. On the Claude API you can acknowledge a slow call with `status: "running"` and deliver its outcome later, and neither message trips the prefix check that preserved thinking applies. This pattern is called async tools. The risk lies in some changes to existing history, such as editing a result that sits before a response with a thinking block. Look up your model's behavior first, because the outcome of a failure depends on the model.